**Errors and warnings compared in the tres-wallets-upload preview**

Before creating anything, the tres-wallets-upload skill in the TRES Finance plugin for Claude Code has Claude validate the user's wallets and show a preview. The skill treats some problems as errors that the user has to resolve and others as warnings.

| Situation | Marking | What happens next |
|---|---|---|
| The address format is invalid | Error in the preview | The user must fix or remove the row before upload |
| The batch contains a duplicate | Error on both rows | The user must remove or fix one of the two |
| The wallet already exists in Tres | Yellow ⚠️ warning | Claude proceeds, since the API will update the wallet |
| The network name is unknown | Warning banner | Claude asks the user to confirm a fuzzy match |

The two kinds of repetition receive opposite treatment. A wallet that is repeated inside the batch is an error, and Claude flags both rows, leaving the user to pick which one to change or delete. A wallet that matches one already stored in Tres Finance is only a warning, and the upload goes ahead because the API updates the existing record.

The two warnings also differ from each other. The yellow mark on an existing wallet comes with an instruction to proceed. The banner for an unknown network comes with a question: Claude finds the nearest value in `ParentPlatform`, the TRES enum of platform identifiers, and the user is asked to approve that match.

Both error cases have the same pair of remedies, which are correcting a row or removing it.